One thousand schools across Africa and more than 300,000 students supported through its programs: those figures describe the scale of one education organization when Anthropic published a customer case study about its use of Claude. Its stated aim is better learning outcomes in the places that need them most, pursued by blending high-tech and low-tech learning solutions. That organization is Rising Academies, which dates from 2014 and began in Sierra Leone.